**Is any `temperature` value safe to send on every API version?**

No value is. A `temperature` of 1 is allowed on Claude Opus 4.8 under Claude API version `2023-06-01`, but there is a version where that same field produces a 400 error whatever it holds and whichever Claude model is named. `top_p` and `top_k` are refused there in the same way. That version is `2026-10-21`.